A crossword publisher has workers vetting batches of clues, and its dashboard paints a tile green as soon as a worker goes quiet. Some green tiles later start moving again.

Quiet is the wrong signal. These workers are threads of a dynamic workflow run in Claude Managed Agents (beta), and a run thread with status `idle` can still continue. The event that marks such a thread as done is `session.thread_status_terminated`, which arrives on the session's primary stream.

Green is also too strong a colour for it. The terminated event says the thread is over, and it says nothing about whether the thread returned a result. No event records the thread's result to the workflow either. A neutral "finished" label on termination matches what the platform reports, and an idle tile should stay marked as still in play.